`client.messages.batches.retrieve` fetches a Message Batch by ID in the Claude API Ruby SDK, and calling it repeatedly is how a program waits for the batch to finish. The returned object's `processing_status` is compared with the Symbol `:ended`. This one-line loop sleeps 60 seconds between checks:

```ruby
sleep 60 until client.messages.batches.retrieve(batch.id).processing_status == :ended
```